**Registering Google Cloud as an identity source for the Claude API**

Workload Identity Federation (WIF) lets a Google Cloud workload trade a Google-signed identity token for a short-lived Claude API access token. Anthropic needs three resources before it accepts such a token: a federation issuer that names who signs the tokens, an Anthropic service account that the workload acts as, and a federation rule that says which tokens map to that account.

The Claude Console builds all three in one pass. Open the Workload identity page at `platform.claude.com/keys/workload-identity`, click **Connect workload**, and pick the **Google Cloud** tile. The wizard registers the issuer, creates the service account and creates the rule. Teams that prefer automation can send identical values to the Admin API.

Google publishes its OpenID Connect (OIDC) discovery document publicly, which is why the issuer is set to discovery mode:

```json
{
  "name": "gcp",
  "issuer_url": "https://accounts.google.com",
  "jwks": { "type": "discovery" }
}
```

One such issuer is enough for Cloud Run, Compute Engine (GCE), Cloud Functions, App Engine, and Google Kubernetes Engine (GKE) with Workload Identity. All of these surfaces produce tokens from `https://accounts.google.com`, so the job of telling workloads apart belongs to federation rules.

Each rule should match two claims from the Google token. The `email` claim holds the readable address of the Google service account, and `sub` holds its numeric unique ID. An address can come back if someone deletes the account and creates another with the same email, but Google never hands out a unique ID twice, so pinning `sub` keeps the replacement account from satisfying the old rule.